**Cache misses that follow a silent turn**

A ski resort's operations assistant requests slow snowpack forecasts. Cache hits hold on most turns, but the logs show misses when a forecast arrives after Claude returned nothing, or after the app left a reply out of the history.

The forecast is a late result from an async tool on the Claude Messages API, meaning a result delivered in a later message. It goes at the end of `messages` and usually leaves the prompt cache alone, but two placements are exceptions:

* **After an empty response, or a response the developer left out:** the late result can invalidate the cache from the previous result on.
* **Right after a response that ends at a `compaction` block:** it can invalidate the cache from the call's latest result before the block on.

The resort's developer matches each miss to one of these cases by looking at what came just before the forecast.